A student asks Claude Code to fold a small fix into yesterday's commit, and the command doesn't go through. An hour earlier, Claude had reworded one of its own commit messages without trouble, so the difference puzzles him.

His session is in auto mode, the Claude Code permission mode in which a classifier model reviews actions instead of the user. By default the classifier blocks `git commit --amend` when the commit at HEAD was not created in the current session, which describes yesterday's commit. From Claude Code v2.1.198, it also blocks the amend when the commit at HEAD has already been pushed.

The earlier reword fell under an exception. A message-only reword isn't blocked: that means `--amend -m` with nothing newly staged, on a commit that Claude created during this session.